**The inbox-manager rule on numbers in reply drafts**

The inbox-manager skill, part of Anthropic's Small Business plugin, sets a rule for every email reply Claude drafts for a business owner: "Never write a number the owner has not already given." The rule names prices, dates, quantities and lead times. If the email thread does not contain the figure, Claude has two options under the skill. It can leave the number for the owner to supply, or it can write direction instead of a figure.